**Closing a matter in the commercial-legal plugin wipes its folder, right?**

No. In the matter-workspace skill of the commercial-legal plugin (anthropics/claude-for-legal), closing moves the folder into an archive. When you run `/commercial-legal:matter-workspace close <slug>`, the skill confirms that `matters/<slug>/` exists and appends a "Closed" entry with today's date to the matter's event log, `matters/<slug>/history.md`. It then moves the folder:

```
matters/<slug>/ → matters/_archived/<slug>/
```

One more step is conditional. If the matter you closed was the active one, the `Active matter:` line in the practice-level CLAUDE.md is set to `none — practice-level context only`. That reset applies only when the closed matter and the active matter are the same.